Hannah is launching a payroll product for mid-sized clinics and her investors have asked how many potential buyers exist and who to call at each one. She has a clear picture of her best-fit customer but no list.

Deepline's build-tam skill, part of the Deepline plugin in the Claude marketplace, builds a Total Addressable Market list, meaning the full set of companies that could buy. According to the listing, it works in three steps. First it sizes the audience. Next it sources companies from ICP filters, ICP being the ideal customer profile, the traits of the companies she wants. Finally it finds contacts at those companies at scale. Hannah's description of mid-sized clinics would supply the filters, and the result would be both companies and people to reach.